Suppose you edit the list from the office, then connect the next morning from a different address. That second address was never tested, and neither were the addresses of your servers or teammates. Only the address you were using at the moment of saving was compared with the list, to keep you from locking yourself out right then. This is the scope of the check that the IP allowlist (beta) settings page performs for Claude Platform and Claude Enterprise organizations.